**My Python app uses `AnthropicVertex`. What do I swap in for Claude Models on Google Cloud (Anthropic managed), and where do the project and region arguments go?**

Use `AnthropicGoogleCloud`, created without those arguments. Code for Claude Models on Google Cloud (Google managed) looks like this with the global endpoint:

```python
from anthropic import AnthropicVertex

project_id = "MY_PROJECT_ID"
region = "global"

client = AnthropicVertex(project_id=project_id, region=region)
```

The Python equivalent for Claude Models on Google Cloud (Anthropic managed) is:

```python
from anthropic import AnthropicGoogleCloud

client = AnthropicGoogleCloud()
```

This client reads your project and workspace ID from environment variables, so set those beforehand and don't pass them at creation. If you use a multi-region or regional endpoint today, check which location the Anthropic managed offering uses.